The S&P Global Plugin's README describes three ways to use its skills in ChatGPT. The skill content can be pasted into Custom Instructions (Settings → Customize ChatGPT), uploaded as a knowledge file within a Project, or added to a Custom GPT's configuration. The scope differs: custom instructions apply globally across sessions, while Project-level files limit the context to a specific workflow.